Hannah builds a client that connects to sessions through Remote Control. She wants the header to show how much effort the session is set to use, and so far she has displayed whatever the user last picked, which may not be what the session applied.

The initialization message in the Claude Agent SDK for TypeScript carries the answer. Version 0.3.234 gave `SDKSystemMessage` (`system`/`init`) an optional `effort` field. It holds the session's applied effort level, or `null` when none is sent. The field is set on Remote Control bridge init frames.

Hannah should read `effort` from the init frame and handle three cases: a level to display, `null` for a session that sends no effort level, and a missing field, because `effort` is optional on the type.